**EFS: is a customer bucket mandatory for anything, or is it always a nice-to-have?**

It's mandatory for Sealed Safety Data. Enterprise Frontier Safeguards (EFS), which is in beta, requires that category to be kept in a bucket in your own cloud account, and Anthropic-managed storage isn't an option for it. Sealed Safety Data consists of prompts, responses, and model reasoning, all encrypted in Anthropic's format. Whether the other data, Transcripts and Safety Cases, must also go to your bucket depends on the platform you use, but for Sealed Safety Data you need the bucket in every case.